Because a run still costs cents, quality takes priority when picking a model for a founder's Claude Managed Agent, and the choice falls on the newest Opus-class model. Two departures each need a prompt from the founder: an explicit wish for cheaper or faster runs leads to a Sonnet-class model, and a question about latency leads to `speed: fast`. This model policy comes from Anthropic's launch-your-agent skill.